**If I ship OpenTelemetry traces of my Claude calls to our observability vendor, whose retention rules apply?**

Your vendor's rules apply once the data is delivered. From then on it's held outside Anthropic, under the retention and access controls of the service you picked. SDK spans travel straight from your environment to your exporter. On the Claude API side, OpenTelemetry export for `/v1/messages` is eligible for zero data retention (ZDR), both Legacy ZDR and the beta Enterprise Frontier Safeguards (EFS ZDR), and each span takes the ZDR eligibility of the feature that produced it. The export isn't HIPAA eligible, although HIPAA organizations can export metadata.